**Q: I'm brand new to Anthropic's small-business plugin. In the crm-autopilot email-logging example, the user apparently doesn't type anything special and just says "Add this thread to the deal." Is that sentence really enough to get it going?**

It is enough in that example. In the crm-autopilot skill's happy-path walkthrough for logging an email to a HubSpot deal, the words "this thread" identify the request as the email path, meaning the skill's flow for logging an email.

The skill then reads the thread and picks out three things. In the sample data, the subject is "Acme Q2 pricing follow-up." The latest message came from Sarah yesterday at 4:12pm: "Confirmed, 50 seats at USD 360/seat works. Sending the signed SOW Friday." The primary external contact is `sarah.lin@acme.com`.